**Q: New to this. When I run `/stakeholder-update` from Anthropic's Product Management plugin, what steps is Claude supposed to go through?**

The stakeholder-update skill gives Claude a workflow of five steps, in this order:

1. Determine the update type by asking whether it is weekly, monthly, a launch or ad-hoc.
2. Determine the audience by asking who the update is for.
3. Pull context from connected tools, or ask you for it when none are connected.
4. Generate the update, structured for that audience.
5. Review and deliver, which includes asking about adjustments and offering to format it for the delivery channel.

The first two steps are questions to you, so the type and the reader are settled before any context is gathered or any text is drafted.